A science reporter is building a timeline of the ways AI agents have been connected to real laboratory equipment. She remembers that Anthropic announced something in this area in the second half of 2026, but she needs the exact date, the name and how finished it was.

The entry she wants appeared in the Claude changelog on Aug 27, 2026, under the headline "The Model Hardware Standard is now available as a research preview." The Model Hardware Standard, shortened to MHS, is a shared specification for AI agents to safely operate lab and manufacturing devices. The changelog labeled the entry Beta and stated that access is by application.

Her timeline line should therefore read: Aug 27, 2026, Model Hardware Standard (MHS), research preview, Beta, access by application. Calling it a general release would be wrong, since interested organizations had to apply.